A file that an agent deletes in a self-hosted Claude Managed Agents sandbox (beta) doesn't vanish from the memory store at once. With default settings, the SDK worker waits for a later sync to verify the file remains gone, then deletes the stored memory. You can also tell it never to delete from the store, and neither choice affects uploads or downloads. These behaviors are the `"enabled"` and `"disabled"` values (Go `environments.MemorySyncDeletionsEnabled` and `environments.MemorySyncDeletionsDisabled`) of the `EnvironmentWorker` option `memory_sync_deletions` (TypeScript `memorySyncDeletions`, Go `MemorySyncDeletions`).